The budget, a refusal, or one of many errors can halt an agent in Claude Managed Agents. When the session uses the async tools beta, the scripts that the agent wrote to call its tools usually remain open afterward, meaning they haven't ended along with the agent's activity. The name for this kind of halt is a "stop".